**A product lead asks for safety evidence on `claude-opus-5-5`**

An engineer has built a support assistant on `claude-opus-5-5`, and the product lead wants to read how that model did in safety evaluations. Figures such as the 1M-token context window or the $4 / MTok input price say nothing on the subject. The link to send is https://www.anthropic.com/claude-opus-5-5-system-card, which opens the Claude Opus 5.5 system card, Anthropic's report of the safety evaluations for that model.